**Our accounting team lives in Teams all day, and I'd rather not move everyone to a new messaging app. What does the finance plugin from Anthropic's knowledge-work-plugins repository offer for messaging?**

Messaging falls under the finance plugin's chat category, which its files write as the placeholder `~~chat`, meaning whichever chat tool the user connects. The server included for that category is Slack. Microsoft Teams is listed as another option, and it is the only alternative that the plugin names for chat. The difference for your team is that Slack comes as an included server and Teams does not. Since the plugin describes its workflows by category rather than by product, and any MCP server in a category works, `~~chat` can refer to Teams once you connect an MCP server for it.